**Before my `ant` admin login, `ant profile list` had no `*` at all. What do I activate now to manage agents with Terraform?**

Pick another workspace login. An admin login leaves `admin` as the active profile, while Managed Agents resources in the beta Anthropic provider need a credential that acts in one workspace on the Claude API. Ordinarily you would restore the profile that was marked `*` beforehand:

```sh
ant profile activate <profile>
```

When nothing was marked, or `admin` itself was, pass that command the name of a workspace login you already have. If you have none, create one:

```sh
ant auth login --profile default
```

A plain login like this is a workspace credential, suitable for types such as `anthropic_beta_agent`.